A freelance consultant named Dieter has inherited a Ruby billing system with a badly named module and several very long methods. The client wants it cleaned up, and Dieter needs to see everywhere a name is used before he changes it.

For this job the Ruby LSP plugin for Claude Code offers a set of navigation and refactoring capabilities. On the navigation side there are find references, which lists the uses of a name, and workspace-wide symbol search, which looks for a class or method across the whole project. On the refactoring side there are rename symbol, extract-to-variable and extract-to-method, along with code actions for quick fixes. Dieter can begin with a request like "find all references to UserController" and follow with one like "rename the Invoice module across the project."